Runners that use Claude Code's self-hosted Agent Proxy need an address that survives the replacement of the proxy's pod in Kubernetes. That address also has to stay private, because the pod should never be given a public one. Both needs are met by placing something stable in front of the pod: a Kubernetes Service, or an internal load balancer, which is required when the runners are outside the cluster. Keep the Service once it exists, since a new Service can get a new address.